**I installed `@aws-sdk/client-bedrock` in my TypeScript app. Is that Anthropic's Bedrock SDK?**

That one is AWS's Bedrock client. Anthropic's package for reaching Claude on Amazon Bedrock's `bedrock-runtime` endpoint from TypeScript is `@anthropic-ai/bedrock-sdk`:

```bash
npm install @anthropic-ai/bedrock-sdk@0
```

Keep the `@0`. It selects major version 0, the last one before API version `2026-10-21`, which Claude models numbered 4.6 or lower don't support on Bedrock. Sending it to them can produce a 400 error.

The package you already have still has a use. Anthropic's example for listing available models needs it in addition, installed with `npm install @aws-sdk/client-bedrock`.